# How to Get a First Report from Windsor.ai for Social Ads

Windsor.ai for Social Ads is a Claude plugin, made by Windsor.ai, for creating, changing and reporting on paid social campaigns in Meta Ads (Facebook and Instagram), TikTok Ads, LinkedIn Ads, Pinterest Ads and Snapchat Ads. These steps lead from installation to a first set of numbers.

1. **Add the plugin to Claude.** It brings a connector named Windsor Social Ads, whose endpoint is mcp.windsor.ai.

2. **Sign in and connect accounts.** The `social-ads-get-started` skill sets up the plugin and takes you to a first answer. That includes signing in to the Windsor.ai social ads MCP (Model Context Protocol) server and connecting your Meta Ads, TikTok Ads, LinkedIn Ads, Pinterest Ads or Snapchat Ads accounts. The same skill handles reconnecting an account.

3. **Request the overall picture.** This command produces a campaign performance report across every connected paid social account:

```
/campaign-report
```

4. **Compare the platforms.** To see spend, conversions, cost per conversion and ROAS (return on ad spend) by social ad platform, with this period set against the previous one, run:

```
/compare-channels
```

5. **Look closer at one platform.** Platform skills analyze and manage ads through Windsor.ai. The `facebook-ads` skill handles Meta Ads, including Facebook and Instagram placements, while `linkedin-ads`, `pinterest-ads` and `snapchat-ads` serve LinkedIn Ads, Pinterest Ads and Snapchat Ads. A question about Facebook Ads performance at the campaign, ad set or ad level belongs to `facebook-ads`.